Rapid progress in AI capabilities asks three things of a scientist: adaptability, an experimental mindset and bigger thinking about what can be done. A learner who wants direct experience of AI's current reach, and who wants to develop one personal idea into a more ambitious form, gets both from one part of AI Fluency for Scientists (beta) on Claude Academy. That part is called "Find the edge of Claude's evolving capabilities".